**Q: What is a "fallback model"? Can any Claude model be one?**

On Claude Platform, a fallback model is a model that takes over a request after that request has been refused. Which models can take over is specified in Anthropic's "Fallback models" reference, so choose from there instead of picking any model that you happen to use.

The same reference says what to change in the request when a fallback model takes over, which means that the refused request may need adjusting. Setting one up therefore involves two checks: confirm that the model is able to take over the refused request, then apply the request changes that are listed for it.